**I assumed the Notion connector for Claude was read-only, so anything I work out in a chat has to be pasted into Notion by hand. Is that right?**

No, it can write to Notion as well. The connector's Claude marketplace listing includes a feature called "Turn chats into docs," which it describes as saving research, plans, specs, and notes as Notion pages. According to the listing, those pages are ones that your team can review and edit. A plan drafted during a conversation, for example, can be saved as a page and then picked up by colleagues in Notion. The tool list includes `notion-create-pages` and `notion-update-page`.